**Managed hosting for a Claude Code container**

Managed sandbox and remote execution services can host the container that Claude Code runs in, and several such services exist. Handing over the hosting does not change the security review. Apply the checklist you would use for a container you operate yourself:

- what is mounted writable
- what credentials and tokens are reachable inside the container
- what the network egress policy, which governs outbound traffic, allows